Claude Code's OpenTelemetry monitoring setup, the one switched on with `CLAUDE_CODE_ENABLE_TELEMETRY=1`, covers Claude Code itself: its usage, costs, and tool activity. The Claude API and Managed Agents are handled separately. Their OpenTelemetry guidance has its own title, "OpenTelemetry for the Claude API," and that is where to look when the thing to monitor is one of those two products.